`access_transparency_not_approved` is an HTTP 400 error code from the Claude Messages API (`POST /v1/messages`). It means that Access Transparency applies to the request and that Anthropic has not approved Access Transparency for the request's user profile or, when the request has no user profile, for the organization. Three remedies exist: use an approved user profile, use a workspace without Access Transparency if the organization has one, or contact Anthropic support.